**Claude Opus 4.5 keeps prior thinking, so I take it the 4.5 generation is the dividing line for Sonnet too?**

It isn't; the two families switch at different versions. For Opus, the Claude API keeps thinking blocks from previous assistant turns by default starting with Claude Opus 4.5 and continuing through later Opus models. For Sonnet, that default begins with Claude Sonnet 4.6 and covers later Sonnet models.

Any Opus model before 4.5, and any Sonnet model before 4.6, gets the other treatment: when you pass previous thinking blocks back, the API strips them from the conversation history automatically. On the models that keep them, the blocks count toward the context window as input tokens.